The wait tool (`wait_20261101`) is an Anthropic-provided client tool in the Claude API and is part of async tools. It is far more restrictive than other tools about optional definition properties: out of the six, it accepts `cache_control` alone, which sets a prompt-cache breakpoint. Adding `strict`, `defer_loading`, `allowed_callers`, `input_examples`, or `eager_input_streaming` to its definition makes the API return a 400 error.